**Comparing Red Team Access and Specialized Access for a constrained product**

An organization building a constrained product through Anthropic's Cyber Verification Program (CVP) may want to know whether one of the two upper access tiers asks for fewer controls. This guide follows version 1.0 of the Anthropic Cyber Defender Program Requirements, the initial version, whose effective date is November 16, 2026. The requirements call such a product a Constrained Offering and call the approved organization the Customer.

*Do the listed controls differ?* No. In the access tier summary, both tiers show separated customer data, vulnerability management, misuse logging and monitoring, a fallback if model access is suspended, a pen test before general availability and a written threat model. A Constrained Offering at either tier counts as an Offensive Constrained Offering.

*What does differ?* The subject of the formal review changes with the tier.

- At Red Team Access, the offering needs a formal review for productizing with Red Team Access capability.
- At Specialized Access, the formal review is for productizing with Specialized Access capability.

*Is the summary list everything?* It is not. At both tiers the Customer must also meet whatever added requirements Anthropic sends in writing. These depend on the product, so two offerings with matching summary rows can still carry different obligations. Anthropic provides them before issuing an Offering Approval, and the Customer must meet and maintain them. The full text of the requirements also applies beyond the table.

*Where is the tier recorded?* The Offering Approval states the access tier for each Program Offering, so that document shows which formal review applies.